**What `codeSessionRetentionIncludeSshAndWsl` deletes, and when**

`codeSessionRetentionIncludeSshAndWsl`, set to `true` in Claude Desktop on third-party (3P) version 18.19841.0 or later, makes the app delete idle Code sessions on an SSH host or in WSL. The app removes the session and its own copy of the conversation on the user's device, and pinned sessions are deleted too. Deletion comes once the session has been idle for the `codeSessionRetentionDays` period plus 7 days. Sessions that have already been idle that long are deleted at the app's first pass after the key reaches the device, which can be within minutes.